**Cowork for batch vendor onboarding**

Cowork lets Claude work across local files and the browser within one session. Batch vendor onboarding shows how this plays out. Claude reads a vendor tracker, contract templates and vendor documents from a folder. It generates contracts such as non-disclosure agreements (NDAs) and Master Service Agreements (MSAs), and it adds each vendor's information to the tracker spreadsheet. For the browser side, Claude fills intake forms in the procurement portal through Claude in Chrome.